**Unsupported files in scanned MCP skills**

Scanned MCP skills are skills from certain Model Context Protocol (MCP) connectors that Anthropic checks before Claude Code loads them. Some contents are unsupported in these skills. A skill that includes a `.zip` archive, or a system file such as `.DS_Store`, doesn't load. Other contents put a skill at risk of failing the scan: compiled code, minified code, or an archive that the scan can't open. A version that fails the scan is blocked.